**Q: After I set custom scopes for single sign-on in Claude Desktop on 3P, people have to log in again whenever their token expires. We send the ID token. What changed?**

Your list is probably missing `offline_access`. In the `inferenceIdpOidc` object of Claude Desktop on third-party (3P), since version 2.7032.0, `scopes` is a space-separated string. While it is unset, the browser sign-in requests:

```
openid profile email offline_access
```

Once you supply your own scopes in ID-token mode (`bearerTokenType` at its default, `id_token`), the app does not add `offline_access` for you. Put it in your `scopes` string yourself. If you leave it out, users sign in again each time the token expires.